`~/.claude/projects/<project>/<session>.jsonl` is the file where Claude Code stores the transcript of a session. Claude Code does not encrypt this file at rest, and it does not encrypt history either. The file permissions of the operating system are the only protection for both. Secrets can reach the transcript during ordinary work: when a tool reads a `.env` file, or when a command prints a credential, Claude Code writes that value into the session's `.jsonl` file in plaintext.